**Q: I talk to Claude Desktop a lot instead of typing. How do I choose between having my words typed out and having a voice conversation?**

Use the chevron next to the microphone button in the composer, the box where you write messages. Claude Desktop v1.25927.0, released on 2026-08-04, added that chevron to switch between dictation and voice mode. The app keeps your choice, so you don't need to pick again each time. The same release also changed the microphone button itself: clicking it starts dictation right away. If you remember the microphone behaving differently before that version, this release is where the behavior changed.